A regulatory counsel at a broker-dealer follows many agencies, but only a few of them regularly force changes to the firm's internal policies. He wants his monitoring setup to record that difference.

The profile kept by the regulatory-legal plugin, part of Anthropic's claude-for-legal repository, has a section called "Regulators we watch". It lists the agencies, bodies, SROs and state regulators that are in scope. It also records which of them are "leading", meaning most likely to drive policy impact, and which are "monitor".

To review or change those labels, he runs `/regulatory-legal:customize` and picks that section. The skill tells Claude to show the current value, ask for the new one, explain the downstream effect, confirm, and write the change to the config.